**Q: `plan/PLAN.md` vs `plan/inventory.tsv` in the single-agent-loop-kit example run: what's the difference?**

Both files sit under `examples/support-desk/example-run/` in `anthropics/single-agent-loop-kit` and concern the audit of the Tamberwick Home support desk, a made-up system with a router and six subagents.

`plan/PLAN.md` is the plan that the audit wrote. It contains a verdict for each subagent, the eval, and the worklist of changes to make. `plan/inventory.tsv` is the supporting table, with one row per subagent holding the evidence behind that subagent's verdict.

Open the plan to learn what the audit decided, and the inventory to see what each decision rested on. Since the plan reveals the verdicts, read it only after finishing your own audit of the example.